Before diagnosing high CPU use in a Zoom Meeting SDK web integration, a developer should establish what hardware and browsers it will run on (low-end laptops, thin clients, mobile browsers), how large meetings are expected to be and if gallery view is a requirement, and whether the app is built on Client View or Component View. These three questions make up the "Clarify the Integration" checklist in "Web: Performance and CPU (Meeting SDK)", a reference in the partner-built Zoom plugin from the anthropics/knowledge-work-plugins repository.